Fallback coverage on Claude Platform is per request path. Configuring fallback, which resends a request to another model after a safety classifier refuses it, for an application's main Claude call leaves the other callers unprotected. Four kinds of paths each need fallback of their own: subagents, background workers, retry handlers and model calls made inside your tools. Any of these can receive a refusal, a response whose `stop_reason` is `refusal`.